Whenever his team changes how their coding agent is set up, Marek, a platform engineer at an online furniture retailer, pastes in the same three toy prompts and skims the output. It takes ten minutes and proves little, since the toys resemble nothing the team ships.

A Claude Code eval suite replaces that habit, and Claude Academy's AI-native SDLC playbook describes how to build one in two steps.

First, the platform engineer collects 20 to 50 real tasks from recent work, each with its expected or accepted outcome.

Second, each task is written as an eval, which is the prompt plus the checks that define acceptable: tests pass, lint is clean, behavior is unchanged, and policy is followed.

Marek goes through the team's recent work, picks tasks whose accepted result is known, and pairs every prompt with checks instead of relying on a skim.